**Q: Where are compliance review cases in Anthropic's Go SDK? I want a list of them and a way to open one by ID.**

Look under `client.Beta.Compliance.Review.Cases`, a beta service in the Anthropic Go SDK for the case resources at /v1/compliance/review/cases. `List` calls GET /v1/compliance/review/cases and returns `*pagination.PageCursor[anthropic.BetaComplianceReviewCase]`. `Get` calls GET /v1/compliance/review/cases/{case_id} and returns one `*anthropic.BetaComplianceReviewCase`.

```go
var params anthropic.BetaComplianceReviewCaseListParams
page, err := client.Beta.Compliance.Review.Cases.List(ctx, params)

var query anthropic.BetaComplianceReviewCaseGetParams
reviewCase, err := client.Beta.Compliance.Review.Cases.Get(ctx, caseID, query)
```

The service name is the plural `Cases`, while the params types use the singular, as in `BetaComplianceReviewCaseGetParams`. `Get` takes the `caseID` string after the context, and `List` takes no ID.